To clear a proposed trademark with a knock-out search and a confidence call, users of Anthropic's ip-legal plugin run `/ip-legal:clearance`. Deciding among take-down, cease-and-desist and monitoring for a possible infringement is the job of `/ip-legal:infringement-triage`, while drafting the takedown or letter with escalation routing falls to `/ip-legal:cease-desist`. Freedom-to-operate analysis uses `/ip-legal:fto-triage`, open-source license obligations use `/ip-legal:oss-review`, and trademark and patent renewal status comes from `/ip-legal:portfolio`. These six are the commands shown by the plugin's cold-start interview in the claude-for-legal repository.